**Q: I assumed the UI in an MCP App is display-only, or else that it needs its own custom message format to talk back to the host. Which is it?**

Neither. MCP Apps, the Model Context Protocol extension that lets servers deliver interactive user interfaces to hosts, was designed with bi-directional communication. In SEP-1865 (created 2025-11-21), the UI runs in an iframe, and the iframe and the host communicate both ways using MCP's standard JSON-RPC base protocol. The authors considered a custom message protocol but chose JSON-RPC because it reuses existing MCP infrastructure, such as type definitions and SDKs, and offers capabilities such as timeouts and errors. SEP-1865 records the design as accepted, and the current MCP specification holds the authoritative requirements.